Workspaces, channels and access attachments are all loaded, and a developer at an airline catering company is ready to mark his review of Claude in Slack as done. Two steps remain.

His data came from the Claude Tag API (beta, Claude Enterprise organizations only), whose lists omit some things, so he first checks claude.ai for the access and channels they leave out. Examples include Bundles (named sets of access such as connectors and repositories) attached to something other than a channel or workspace, and Enterprise Grid workspaces that aren't set up.

Then he compares everything with the company's policy and flags what it forbids. Typical flags are an unapproved channel where Claude is on, or a channel whose guest policy is `allow`. The values to test are in each channel's `settings`, under `enabled` and `guest_policy`, read with `include_inherited` set to `true`.